**The Salesforce beta plugin in Claude Desktop**

The Salesforce beta's plugin stops working in Claude Desktop as soon as the admin changes the marketplace entry and the managed MCP server entry to the current values. Each user therefore installs and connects the new Salesforce plugin. In Claude Desktop, the user opens **Plugins**, selects the Salesforce plugin in the section named after the organization's marketplace and clicks **Add**. Back in **Plugins**, the user clicks **Add** next to **salesforce** under **From your organization** and signs in to Salesforce in the browser.